**Organization webhook endpoints: a ceiling of 32**

Organization webhook endpoints are URLs, registered through the Admin API under `/v1/organizations/webhooks`, where Anthropic delivers events about an organization. The feature is in beta on the Claude API, with the beta header `webhooks-2026-10-07`. Each organization can hold up to 32 of them. The count includes every endpoint whatever its `state`, so 30 `enabled` endpoints and 2 `disabled` ones already reach the maximum.